**Why is `bashEditDiff` missing from my PostToolUse input?**

*I thought Claude Code always recorded Bash file changes. Some sessions have it, some don't.*

Recording is conditional. `tool_response.bashEditDiff` is the list of files a Bash command changed in a Git repository, available in Claude Code v2.1.269 or later as a best-effort public beta. The `bashEditDiffEnabled` setting governs it:

- When the setting turns recording on, changes are recorded in every permission mode.
- Otherwise, they are recorded only in auto mode and `bypassPermissions` mode, and only when Claude Code directs Claude to edit files through Bash.
- Setting it to `false` turns recording off.

The setting's reference entry says which files are allowed to set it. Even with recording active, background commands and read-only commands carry no diff.